An existing reporting job that fetches an Anthropic organization's usage or cost numbers over plain HTTP can keep running, but it cannot be ported to an SDK method one for one. The endpoints behind such a job, `GET /v1/organizations/usage_report/messages` and `GET /v1/organizations/cost_report`, were left out of the Anthropic SDKs and must be called with raw HTTP. They are the Admin API's older reports, classed as legacy and still supported.